Out of habit, the developer of a deal tracker for a veterinary clinic group reaches for the cheapest model available. The feature condenses building subleases for the managers who decide on renewals, and the group signs only a few dozen a year.

For legal summarization on the Claude API, the recommended starting point is Claude Opus 5.6 (`claude-opus-5-6`). The reason is that a legal summary has to be accurate. A smaller model such as Claude Haiku 5.5 (`claude-haiku-5-5`) is worth trying when cost becomes a concern because the documents are very large or very numerous.

At a few dozen agreements, the tracker can begin on Opus 5.6. Should the group later load a large backlog and find the bill too high, that is the moment to test Haiku 5.5 on the same documents.